During a UX design review of a VR/MR experience for Meta VR and Horizon OS, a coding agent may need guidance on accessibility, spatial layout, interaction patterns and comfort guidelines. The Meta VR plugin, listed in the Claude marketplace, includes a skill on those subjects, aimed at designing experiences that are comfortable and intuitive. That design skill is called `hz-immersive-designer`.